**Worked example: a search box and Next/Previous buttons for invites**

An administrator is building a small internal screen that shows the organization's invites. The data comes from List Invites, `GET /v1/organizations/invites`, which is part of the Claude API's beta organization API. The requests are shown in curl.

*Search box.* Someone types `User@Example.com`, while the invite was sent to `user@example.com`. The screen passes the text to the `email` parameter, which filters by the address the invite was sent to:

```bash
curl -G https://api.anthropic.com/v1/organizations/invites \
    --data-urlencode 'email=User@Example.com' \
    -H 'anthropic-version: 2026-10-21' \
    -H "Authorization: Bearer $ANTHROPIC_API_KEY"
```

The invite still matches. The filter is case-insensitive and normalized, behaving like the `email` filter on the Users list.

*Next button.* Pagination works with cursors, which are object IDs used as markers in the list. Each response reports `last_id`, the last ID in its `data` array. Suppose it is `invite_015gWxCN9Hfg2QhZwTK7Mdeu`. Sending that value as `after_id` fetches the page immediately after that invite:

```bash
curl -G https://api.anthropic.com/v1/organizations/invites \
    -d 'after_id=invite_015gWxCN9Hfg2QhZwTK7Mdeu' \
    -H 'anthropic-version: 2026-10-21' \
    -H "Authorization: Bearer $ANTHROPIC_API_KEY"
```

*Previous button.* The screen also stores `first_id`, the first ID in `data`. Clicking Previous sends it as `before_id`, and the endpoint returns the page immediately before that invite. Either `first_id` or `last_id` can be null, so the screen checks for a value before it builds a request.